Whenever an API call fails during testing, the team behind a Claude-powered invoice extractor logs the case with a score of zero. Their accuracy number dips on busy days, and restarting the script never retries those invoices.

The `/claude-api build-eval` runner design avoids both symptoms with one rule: an attempt that failed before producing a scorable output never goes into `results.jsonl`, the per-case scores file. It goes into the `errors.jsonl` sidecar.

Two things break otherwise. Resume is keyed on `(case, rep)`, meaning a case and its repetition number, and it skips whatever is already written. A failure row at that key makes resume skip the invoice forever. The zero also scores a plumbing problem as a model failure. With the failure in `errors.jsonl`, the slot stays open, and a later success in `results.jsonl` supersedes the error rows.